A 429 error may appear when a Zoom RTMS integration calls free models (Gemma, Qwen, DeepSeek) via OpenRouter. For that case, the AI Integration Patterns guide in the Zoom plugin for Claude advises "Implement retry with backoff, stagger requests": the app waits before trying a failed call again and spreads its calls out over time. In the guide's table of free model considerations, the limitation behind these errors is named "Rate limiting".